Who operates the platform decides whether Claude usage on Google Cloud yields audit events for human access by Anthropic staff. Under Google's operation, in Claude Models on Google Cloud (Google managed), the platform counts as partner-operated and is excluded. With Claude Models on Google Cloud (Anthropic managed), events are produced in the Compliance API, and Google Cloud credentials are what you use to read them. Those events belong to Access Transparency.